**What is the math-proof plugin for Claude Code, and what do I actually get from it?**

math-proof is one of Anthropic's own plugins for Claude Code, distributed through the `claude-plugins-official` marketplace under the Apache-2.0 license. It supplies two skills aimed at hard, research-level mathematics problems: `/math-proof:solo` and `/math-proof:siege`. Both work on a single problem, which you state in full. Whichever skill you choose, everything it writes goes into a run folder, Claude Code's web tools are switched off for the duration of the run, and the final product is a self-contained file called `proof.md`.